"Test connection" is the button that runs the connection test while an admin sets up Claude-issued auth, the beta identity source of Enterprise-managed auth for connectors on Claude's Team and Enterprise plans. If the test fails, there are three things to check. The organization's issuer URL must be trusted in the correct workspace of the connected service. The tenant ID entered in Claude must be correct. The workspace must also have an account with the admin's own email address.